Reaching a spending cap pauses dynamic workflow runs in Claude Managed Agents (beta), and the pause can be undone: a run that the cap paused resumes when the developer raises the cap or removes it. The decision to have a cap at all comes earlier, at session creation, because adding one to an existing session isn't possible. This cap, which covers the session's spend with runs included, is the session budget. Its `max_list_cost.amount` is in cents (`"500"` means $5).